`subagents.predefined_agents`, the roster of a coordinator in Claude Managed Agents (beta), is capped at 20 unique agents. The cap counts distinct roster members rather than running instances, since the coordinator may spawn multiple copies of each one. A single reviewer entry, for instance, can be spawned several times. A separate limit allows at most 25 child threads per session, with idle threads included in the count.